**Getting an exact template into an open workbook or deck with Claude**

When you want a particular spreadsheet or slide template reproduced exactly in the file you're working on, build that template into a custom skill, which is how you teach Claude your specific workflows. With the skill enabled in your Claude settings, the template can be loaded as is into the currently open file. The add-ins that do this are Claude for Excel and Claude for PowerPoint.